Riders of a regional bus network chat with a trip helper built on `claude-opus-5-5`. Refused messages get resent to `claude-opus-4-8` with only the model name swapped, and each resend shows up on the bill at the normal price.

Fallback credit lowers that cost. It is a Claude API beta enabled by the header `fallback-credit-2026-07-01`. When the retry to another model sends the refusal's token as `fallback_credit_token`, it is billed at cache read prices. Those prices differ by model, so no single figure applies. In Python:

```python
retry = client.beta.messages.create(
    model="claude-opus-4-8",
    max_tokens=1024,
    cache_control={"type": "ephemeral"},
    messages=messages,
    fallback_credit_token=response.stop_details.fallback_credit_token,
    betas=["fallback-credit-2026-07-01"],
)
```

Here `response` is a refusal that carries a token, from a first request sent with the same beta header. A retry without the token gives up the credit and goes through at the normal price. It also runs server tools again if the refused request used any.